While debugging a research assistant, Tomasz wants to see what happened in just one strand of an agent's job, both as a history and as a live feed in his terminal. His Rust service also has a reply box that he hoped to connect at the same level.

The Anthropic Rust SDK reads the events of a single Managed Agents session thread through the beta accessor `client.beta().sessions().threads().events()`, which has two methods. `list(EventListParams)` calls `GET /v1/sessions/{session_id}/threads/{thread_id}/events` and returns `Page<BetaManagedAgentsSessionEvent>`. `stream(EventStreamParams)` returns `EventStream<BetaManagedAgentsStreamSessionThreadEvents>`.

```rust
// params: EventStreamParams
client.beta().sessions().threads().events().stream(params).await
```

Neither method writes: this accessor has no `send`. The `send(EventSendParams)` method belongs to the session-level accessor `client.beta().sessions().events()`, so Tomasz has to connect his reply box there.